The YAML frontmatter of a Claude Code `SKILL.md` file is the block of settings between `---` lines at the top. The claude-automation-recommender skills reference, in the claude-code-setup plugin, lists seven fields, among them `description` for what the skill does and when to use it and `allowed-tools` for restricting tool access:

```yaml
---
name: skill-name
description: What this skill does and when to use it
disable-model-invocation: true  # Only user can invoke (for side effects)
user-invocable: false           # Only Claude can invoke (for background knowledge)
allowed-tools: Read, Grep, Glob # Restrict tool access
context: fork                   # Run in isolated subagent
agent: Explore                  # Which agent type when forked
---
```